A theater's ticketing chatbot missed its eval target by a hair at low effort. The developer, who is looking for a cheaper Claude API configuration, worries that an unlucky run has just ruined the search.

A false fail is the cheaper of the two possible errors in the model × effort cost walk. Its only effect is to send the walk one cell right, to the next effort level on the same model tier, whereas a false pass can prune the true winner. The walk still guards against it. A fail that lands inside the noise bar of the quality floor is re-tested before the walk steps right on its account. The floor is the score registered before round 1, and the noise bar is the variation measured from baseline repeats. The chatbot's low-effort cell therefore gets another run before higher effort is tried.